`client.files()` is the entry point to the Files API in the Anthropic Rust SDK. Calling it on a client gives access to the file operations, such as uploading a PDF that later messages to Claude can reference. No beta header is needed for these calls. In this example, `upload` is an `anthropic::Upload` value that describes the file being sent:

```rust
let file = client.files().upload(upload).await?;
```